**Kiro and Cherry Studio: partial MCP extension support**

Kiro and Cherry Studio are host applications, meaning apps where people use Model Context Protocol (MCP) servers directly. According to the community-maintained Extension Support Matrix, Kiro has partial support for MCP Apps, the extension for interactive HTML interfaces rendered inline in the conversation. Cherry Studio has partial support for MCP Apps as well, and also partial support for Skills over MCP, the extension for discovering skills and reading their instructions and supporting files.